**Claude Code CLI startup**

Claude Code's CLI starts faster, Anthropic's changelog reported. The stated reason is that two setup steps, sandbox setup and MCP (Model Context Protocol) setup, no longer hold up the first frame, the first screen that the tool draws at launch. Anthropic listed the faster startup alongside two other Claude Code improvements in the same entry: smaller native downloads and lower memory use.